An agency builds branded shopping assistants and gives every client project its own workspace on Claude Platform. A dozen more projects are expected this year, and the lead developer would like each workspace's safety data to land in a separate bucket.

With Enterprise Frontier Safeguards (EFS), the beta that writes Sealed Safety Data to customer-owned storage for eligible organizations, per-workspace buckets are supported on Claude Platform and on Claude Platform on AWS. The developer selects each workspace's bucket in the Claude Console.

The choice of provider affects the next step. Claude Platform accepts Amazon S3 or Google Cloud Storage. For Google Cloud Storage, Anthropic limits the number of buckets and workspaces, so the agency should talk to its Anthropic account team before committing to that design. With Amazon S3, several buckets can be connected in the same AWS account, each with its own CloudFormation stack or Terraform folder.